**Oops, I clicked "Allow for all scheduled runs" when my Claude scheduled task wanted to use a Microsoft 365 tool. How do I take that back?**

That choice lets later runs of the task use the tool without asking you. To undo it, open the scheduled task, set it to **Manual**, and remove any approval listed under **Always allowed**. Do both steps.

Each scheduled task in Claude has its own approval mode, so look at every task that uses the Microsoft 365 connector. For any task where you want to approve changes yourself, such as sending mail or updating a file, select **Manual**. When Claude asks during a run, **Allow once** approves only that change.